**A teammate told me to set `patchJsMedia` to true when initializing the Zoom Video SDK for Web. Is that the recommended setting, and what else can I set?**

Your teammate is right: the API reference in the Zoom plugin for Claude marks `true` as the recommended value for `patchJsMedia`, which patches JS media. It is one of four optional booleans in the `InitOptions` interface:

```typescript
interface InitOptions {
  patchJsMedia?: boolean;      // Patch JS media (recommended: true)
  webrtc?: boolean;            // Enable WebRTC mode for HD
  enforceMultipleVideos?: boolean; // Force multi-video mode
  stayAwake?: boolean;         // Prevent screen sleep
}
```

Use `webrtc` to turn on WebRTC mode for HD, `enforceMultipleVideos` to force multi-video mode, and `stayAwake` to keep the screen from going to sleep.